**I thought reusing a code execution container was optional. Why does the Claude API reject my follow-up after Claude's code called my tool?**

Reuse stops being optional once a programmatic tool call, meaning a call that Claude's code makes from the code execution container, is waiting for your result. The paused response includes a `container` object with an `id`, and your continuation request has to send that ID back. If programmatic calls are pending and no container ID is supplied, the API refuses the request. In the Python SDK, where `history` is your full conversation plus the tool result and `tools` is your original tools array:

```python
client = anthropic.Anthropic()

response = client.messages.create(
    model="claude-opus-5-6",
    max_tokens=4096,
    container="container_xyz789",
    messages=history,
    tools=tools,
)
```